Supermetrics Marketing Analytics, a plugin in the Claude marketplace, lists more tools than its query, discovery and management ones. Its tool list for Claude also includes `campaign_and_resource_get`, `get_dashboards`, `get_business_context`, `read_audits_and_monitors`, `get_user_and_team` and `get_today`. Five further tools on the list are `creative_picker`, `marketing_utilities`, `supermetrics_guide`, `get_support_tickets` and `contact_supermetrics`.